PreModelSwitch hooks in Claude Code run before a requested model switch applies, and they can block the switch or ask you to confirm it. You or your organization can configure them. If a managed plugin or its hooks fail to load, you can still switch models: that plugin's PreModelSwitch hooks don't run, so a switch that one of them would have blocked can go ahead. Other PreModelSwitch hooks that did load still run and can block it.